**Counting web activity in a research agent**

*My research agent on Claude Managed Agents searches and reads pages all day. I'd like a weekly chart of searches versus fetches. Will the usage event give me both?*

It has a counter for each, but only one is worth charting. The `server_tool_use` part of the `session.usage` event contains `web_search_requests` and `web_fetch_requests`. The search counter gives you the first line of your chart. The fetch counter is informational and currently always reads 0, because web fetch is not metered. A flat zero there says nothing about whether your agent fetched pages, so leave that series off the chart rather than reading it as a sign that fetching is broken.